**The refused request had the fast mode and thinking binding betas on. What goes on the fallback credit retry?**

Fallback credit (beta) normally requires a refused Claude request and its retry to send identical betas. These two have exceptions that vary by platform.

`fast-mode-2026-02-01` is exempt on the Claude API, so it doesn't have to match there. On Claude Models on Google Cloud (Google managed), the retry must leave it out.

`thinking-binding-controls-2026-08-01` is exempt in general. The exemption doesn't cover Amazon Bedrock or Claude Models on Google Cloud (Google managed), where the retry has to match the refused request.

So a Google-managed retry of a request that sent both betas omits `fast-mode-2026-02-01` and keeps `thinking-binding-controls-2026-08-01`.